`agent.name`, `skill.name`, `plugin.name`, `marketplace.name`, `mcp_server.name` and `mcp_tool.name` are the attribution attributes on Claude Code's OpenTelemetry events `claude_code.api_error` and `claude_code.api_refusal`. The first event is logged when an API request to Claude fails, and the second when a request returns `stop_reason: "refusal"`. These six attributes give the skill, plugin, agent and MCP attribution for the request, and they are subject to redaction.